**28, 90 and 120 days: finding cash that is sitting still**

Three thresholds mark inventory that should not be bought again. Selling nothing for 28 days makes an item zero velocity, shown with the money it holds. Going 90 days without movement makes it dead stock, a candidate for clearing, bundling, or a discount. Holding enough to last over 120 days makes it overstock, shown as surplus units and dollars. All are listed apart from the reorder candidates, and their cash is summed. The inventory-planner skill in Anthropic's Small Business plugin describes that sum as usually the report's most surprising figure and often its most useful.